About 600 tokens of context instead of 78KB is the saving that one accounting extension's Claude marketplace listing reports. The listing attributes the smaller figure to on-demand loading: only 3 meta-tools are listed, and individual operations are brought in when they are needed. All 358 operations remain reachable under this arrangement, even though they are never loaded together up front. The extension that claims this design is Jaz Accounting.